`Anthropic.GoogleCloud` and `Anthropic.Vertex` are different NuGet packages of the Anthropic C# SDK, one for each Google Cloud offering. `Anthropic.Vertex` supports Claude Models on Google Cloud (Google managed). `Anthropic.GoogleCloud` supports Claude Models on Google Cloud (Anthropic managed) and provides `AnthropicGoogleCloudClient`, which is in beta. That client gets its workspace from `WorkspaceId` on an optional `GoogleCloudClientOptions` value, or from the `ANTHROPIC_GOOGLE_CLOUD_WORKSPACE_ID` environment variable.